A React Native app that needs Zoom's native Meeting SDKs, MobileRTC for iOS and ZoomSDK for Android, can reach them through a wrapper with a JavaScript interface. The wrapper is the React Native package for the Zoom Meeting SDK, whose JS API is named `@zoom/meetingsdk-react-native`. Architecture notes in the partner-built Zoom plugin for Claude (anthropics/knowledge-work-plugins) state the relationship in one line: "The React Native package is a wrapper around native Meeting SDKs."